**How are the recipes in the Claude Cookbooks grouped?**

The README of the Claude Cookbooks (GitHub repository anthropics/claude-cookbooks) contains a table of recipes, where a recipe is a guide or notebook on one topic. That table sorts them into five categories:

1. Capabilities
2. Tool Use and Integration
3. Third-Party Integrations
4. Multimodal Capabilities
5. Advanced Techniques

When you are looking for an example, pick the heading closest to your task and follow the links listed under it to the relevant folder or notebook.